Specs at Carlos's meal-kit company now arrive quickly because Claude writes them, yet as tech lead he suspects that requirements still shift once developers have begun. He has been tallying complaints from stand-ups on a whiteboard.

The lagging indicator for the requirements and design play in Claude Academy's AI-native SDLC playbook measures this: requirements rework after build starts. It relies on two files. One is spec.md, the requirements and design spec Claude produces from the approved intent.md. The other is plan.md, whose first commit serves as the cutoff.

For a given change, Carlos finds the date of the first plan.md commit, then counts the spec.md commits dated after it. That count is the rework figure for the change. The Git log gives it directly, so the whiteboard tally isn't needed.